**Listed, readable, or gone: states of content in the Compliance API**

In the Claude Compliance API, appearing in a list and having retrievable content are separate properties. An integration that assumes one implies the other will misread several ordinary situations.

Some items are listed but cannot be read. When a user deletes a chat in claude.ai, the chat stays in the listing with its `deleted_at` field populated, while its content is no longer returned. Local sessions, which run on users' machines, can reach a similar state for a different reason. If the organization's customer-managed encryption key cannot currently be used, session metadata is still listed, but a request for local transcript content returns 503 Service Unavailable.

Remote sessions, which run in the cloud, behave differently on deletion. A deleted remote session drops out of the listing altogether, and the messages endpoint answers 404 for it. Code that detects deleted chats by reading `deleted_at` therefore finds no listed entry to inspect for a deleted remote session.

A third group is readable, but in another form than the one uploaded. claude.ai stores certain chat attachments as extracted text, including some Word, PowerPoint, and PDF uploads. For those attachments the file content endpoint returns the extracted text, and the original file is not available through the Compliance API.

Finally, two kinds of removal put content out of reach. The Compliance API does not include content that the organization's retention policy has removed, and it does not include content that was hard-deleted through the Compliance API itself. A hard delete is permanent and has no recovery window, so content that must be kept is retrieved and archived beforehand.